For his thesis chapter, a graduate student named Felix has been opening a new Claude chat for each Google Doc and carrying notes between them by hand. He wants Claude to compare his outline, his literature review, and his advisor's memo together.

Claude's Google Drive connector allows multiple files in a single chat, which gives Claude comprehensive context. Felix clicks the plus sign in the chat, selects "Add from Google Drive," and then searches his recently accessed documents or pastes a document's URL. Claude accesses and processes the documents when he sends his message.

There is one condition. The documents must fit within the conversation's context window, the amount of content that a conversation can hold.